**Questions about variables that no Claude Code settings file can set**

*Can managed settings set any environment variable through `env`?*

No. The `env` key holds environment variables for Claude Code sessions, but some names are ignored from every file: user, project, local, and managed alike.

*Why does `CLAUDE_CODE_REMOTE` in my `env` block do nothing?*

It's an identity variable that Claude Code's hosting environments own. Variables of that kind, `CLAUDE_CODE_ACCOUNT_UUID` among them, are ignored wherever a settings file sets them.

*What about the messaging variables?*

Claude Code exports `CLAUDE_CODE_MESSAGING_SOCKET` and `CLAUDE_CODE_MESSAGING_TOKEN` itself, so it disregards file values for both. Ignoring the socket requires v2.1.224 or later, and ignoring the token requires v2.1.228 or later.

*What does "launch environment only" mean?*

Claude Code reads the variable from the environment it's started from and ignores it in all settings files. This group includes:

- `CLAUDE_CODE_RESTRICTED`
- `CLAUDE_CODE_EVEN_MORE_DANGEROUSLY_SKIP_PERMISSIONS`
- `CLAUDE_CODE_PROJECT_DIR_NAME`, which requires v2.1.234 or later
- `CLAUDE_CODE_WARN_DISK_FREE_GIB` and `CLAUDE_CODE_WARN_MEMORY_FREE_GIB`, which require v2.1.304 or later

*I want a settings file to name a Project. Is `CLAUDE_CODE_ATTRIBUTION_PROJECT` in `env` the way?*

It isn't. That variable is also read from the launch environment only and is ignored from every file, which requires Claude Code v2.1.305 or later. A settings file names a Project with the `attributionProject` key.